Forty thousand scanned veterinary case notes need short summaries, so a clinic software vendor submits them to the Claude API as a batch, a group of requests sent together. When the results come back, a few notes have a refusal where a summary should be. An intern has been pasting those notes into a chat window by hand.

The Claude Platform example "Retrying refused batch requests" replaces that manual work with two steps. First, go through the results of the original batch and find the requests that were refused. Second, send those requests to another model in a second batch. The pattern fits because the vendor keeps working in batches, and the follow-up batch holds just the refused notes instead of all forty thousand. The model is what changes between the two rounds: the second batch goes to a different model than the one that refused.